**Writing `availableModels` entries for Amazon Bedrock**

`availableModels`, the model allowlist, should contain inference profile IDs when `enforceAvailableModels` is set in Claude Code's managed settings (Amazon Bedrock Invoke API, v2.1.287 or later). The startup model checks compare every entry with the inference profile ID they would send, and the region prefix is part of that comparison. For a deployment whose models resolve to `us.` profiles, this configuration permits Opus 4.8 and Sonnet 4.5:

```json
{
  "availableModels": ["us.anthropic.claude-opus-4-8", "us.anthropic.claude-sonnet-4-5-20250929-v1:0"],
  "enforceAvailableModels": true
}
```